A paralegal assembling a trial binder needs the complete wording of one opinion, plus a quick summary of what the state's evidence rules say about out-of-court statements. She wonders whether the research plugin her firm uses in Claude will supply both.

Neither request suits the CoCounsel Legal plugin for Claude, which brings Westlaw Deep Research to CoCounsel Legal subscribers. The plugin is not meant for retrieving the full text of a specific document. Nor is it meant for summarizing what a specific statute, regulation or treatise says on its own. Its README gives two examples of requests to avoid: "what does the California Evidence Code say about hearsay?" and "what does Wright & Miller say about Rule 11?"

A question about how a statute is being interpreted and applied, or how courts have ruled on an issue, does fall within the plugin's intended use.